**Q: Voice input for coding sounds like a gimmick. Does anyone serious dictate prompts to Claude Code?**

The people who build it do: most of the Claude Code team's coding is done by speaking. Their reasoning is that you speak roughly 3× faster than you type, and your prompts get more detailed as a result. The benefit is therefore both speed and the amount of detail that reaches Claude.

To try it in the Claude Code CLI, run `/voice` and then hold the space bar. On Desktop, press the voice button (microphone icon). Voice is off by default in Claude Code, and your organization's policy may disable it.